A new operations manager inherits her company's Claude API administration. A colleague mentioned attaching a workspace to the tracing export yesterday, and she wants to confirm that it happened and see what else is attached.

The export is a telemetry destination, which is an OpenTelemetry destination registered for the organization. The beta Claude API has an endpoint named List Telemetry Destination Workspaces for this check:

```
GET /v1/organizations/telemetry_destinations/{destination_id}/workspaces
```

It lists the workspaces on the destination's workspace list, newest entry first. Because of that order, an entry added yesterday appears ahead of older entries, which makes her colleague's change easy to spot. She fills in `{destination_id}` with the destination she is reviewing. This call is the way to read the list of an `include` or `exclude` destination, since the list isn't part of the destination object.